To take a suggested follow-up such as `3: /code-review high` without retyping it, a user presses its number, `1`, `2` or `3`, while the prompt box is empty, or clicks on it. The text lands in the box as an editable draft, and sending it is left to the user, who presses Enter when it reads right. To clear the list away instead, the key is `0`. These are the controls of next-steps, a plugin in the anthropics/claude-plugins-community repository.